**An expired certificate on an added Docker Compose host**

Suppose a second Docker Compose host of an MCP tunnel in Claude Enterprise holds an expired server certificate copied from the first host. Don't renew it there. Renew on the first host if that copy is also due, and bring the new certificate across. Installs where you issue the certificate yourself also skip the built-in procedure and use your own renewal. What remains is the setup component's renewal, run in a cluster or on the first host, after rerunning setup if its last run failed.